**`xhigh` or `high` effort, auto mode and fewer interactions in Claude Sonnet 5 coding products**

The effort parameter trades Claude's intelligence against token spend. For coding products built on Claude Sonnet 5, the recommended levels are `xhigh` or `high`. Two product decisions accompany that setting: add autonomous features, such as an auto mode, and reduce the number of human interactions that users are required to make. The three measures share a goal, which is to maximize both performance and token efficiency in the coding product.